**The CRM Recap in the Estate & Tax Brief**

Anthropic's Claude for Financial Advisors plugin includes a skill called `estate-and-tax-brief`, a set of plain instructions for preparing a meeting-ready brief on one client household. Its first step, titled "Since We Last Met — CRM Context," tells Claude to query the household's CRM (the firm's client relationship system) for the most recent meeting notes and for open action items related to the estate plan, meaning trust funding, titling and beneficiary designations. The recap opens the brief, so the advisor sees what has or hasn't changed before reaching the current comparison.

The query runs at two grains. Claude is to read the notes, tasks and events on the household record itself, and also those on each person contact. In Wealthbox a household is itself a contact with its own id, and the same list calls run against it. Estate items are routinely linked to the household record rather than to either spouse, so a contact-only lookup silently misses them.

Every action item gets its own status on its own line: done, not done, or no update since it was logged. That status comes from the CRM record. Claude may not infer "done" from a later note, and it may not describe a meeting that the CRM doesn't record. A single closing line reporting that no updates are available does not satisfy the rule, because the advisor reads the list item by item.

When the CRM read returns `NOT CONNECTED`, Claude puts this sentence where the recap would go, with a "— pending [system]" marker: "This is where I'd pull [household]'s last meeting notes and action items from [system], but it isn't connected in this session." It then continues to Steps 2–4 and writes the brief. If the advisor already supplied a summary or their own notes, the recap is built from those.